**A coworker insists the only way to delete a Claude project is from the main projects list. I could swear I've done it from somewhere else. Who's right?**

You are. A classic project in Claude can be deleted from two places: the "Projects" page or the project's own page. On the "Projects" page, the three-dot ("...") menu is in the upper right corner of the project. Inside the project, the three-dot button sits next to the pin.

Either way, you select "Delete" and then confirm by clicking "Yes, delete" in a pop-up. Both routes are permanent, taking the chats, files, and instructions with them, and an archived project has to be unarchived before it can be deleted.